# Four scoping mistakes when tracing Claude calls with the Anthropic Python SDK

Much of an OpenTelemetry trace's shape depends on what is active when a call runs and on when things are closed. These mistakes come from a tutoring app that uses the Anthropic Python SDK.

**Calling Claude outside the handler's span.** The SDK span then stands apart from the app's spans. Make the call from within one of your own spans, and confirm that the tracer provider (which creates spans and passes them to the exporter) is set up properly. Go has a related rule: a tool's spans should start from the `ctx` that the tool runner passes in.

**Expecting read-loop spans to be children.** Spans begun while consuming a stream are siblings of `anthropic.messages.create`. One span of yours that encloses the call and the loop groups them with the request.

**Walking away from a stream.** The SDK span ends only after a full read or a close. Close any stream that you quit reading partway.

**Tagging students by email.** Baggage is a set of key-value pairs in the W3C `baggage` header, and its `user.id` entry is copied to the request's Claude API spans. The API drops values that contain an email address, so use an opaque ID, attached around the call and detached in `finally`:

```python
from opentelemetry import baggage, context

client = Anthropic()

token = context.attach(baggage.set_baggage("user.id", "4f2a"))
try:
    message = client.messages.create(
        model="claude-opus-5-6",
        max_tokens=1024,
        messages=[{"role": "user", "content": "Hello, Claude"}],
    )
finally:
    context.detach(token)
```

This needs the W3C baggage propagator registered. For organizations with a HIPAA or FERPA data-handling restriction with Anthropic, the API doesn't set `user.id`.